**Configuring an advisor for a Managed Agents session**

The advisor joined Claude Managed Agents on August 7, 2026. It is a model that the session's primary thread can consult mid-turn for strategic guidance. To set one up, add an entry of this type to the agent's multiagent roster and name the `model` to consult:

```json
{"type": "advisor"}
```

One constraint governs the choice: the advisor model must be at least as capable as the model the agent itself runs on.